A student building a small review page for her lab's project spec has to decide what data to keep for each piece of feedback and for the page as a whole. The document-critique template in the playground plugin of Anthropic's claude-plugins-official GitHub repository gives a shape for both. Each suggestion object has seven fields: `id`, `lineRef`, `targetText`, `suggestion`, `category`, `status` and `userComment`. The `status` is `pending`, `approved` or `rejected`.

```javascript
const suggestions = [
  {
    id: 1,
    lineRef: "Line 3",
    targetText: "description: Creates interactive...",
    suggestion: "The description is too long. Consider shortening.",
    category: "clarity",
    status: "pending",
    userComment: ""
  },
  // ... more suggestions
];

let state = {
  suggestions: [...],
  activeFilter: "all",
  activeSuggestionId: null
};
```

The `state` object holds three things: `suggestions`, `activeFilter`, which starts as `"all"`, and `activeSuggestionId`, which starts as `null`.